The claude-code-playground Individual Contributor License Agreement v2.2 specifies a label in section 7 (Third-Party Work). When a contributor submits work that is not their original creation, it goes to Anthropic, PBC separately from any of the contributor's own Contributions and is conspicuously marked "Submitted on behalf of a third-party: [named here]". The bracketed part of the marking is the place where the third party is named.